**Q: I was going to drop the EFS eligibility list into our company-wide shared drive so nobody has to ask me for it. Any problem with that?**

Don't put it there. Anthropic's eligibility list for Enterprise Frontier Safeguards (EFS) is confidential under your Agreement with Anthropic, and that sets two limits on handling it.

The first limit is purpose: the list is for checking whether a customer is eligible for EFS, and for nothing else. The second is audience: it can be shared only with people inside your organization who need to see it to do that eligibility work. A drive that every employee can open goes past the second limit. Keep the list where only the people running the checks can reach it.